Omar has finished his values file for a sandbox environment and prepared the `cma` namespace. His team lead wants to read the generated manifests before anything reaches the cluster, and Omar is unsure where Helm should fetch the chart from.

The cma-sandboxes Helm chart, part of the Kubernetes recipe in the anthropics/anthropic-cli repository, is installed from an OCI registry, addressed with an `oci://` URL. `helm template` renders the manifests for review, and `helm install` with the same arguments installs them:

```sh
helm template cma oci://us-docker.pkg.dev/anthropic-public-registry/sandboxes/charts/cma-sandboxes --version <version> --namespace cma -f my-values.yaml
helm install cma oci://us-docker.pkg.dev/anthropic-public-registry/sandboxes/charts/cma-sandboxes --version <version> --namespace cma -f my-values.yaml
```

The first `cma` is the release name, `<version>` is the chart version he wants, and `-f` supplies his settings. The controller, gVisor nodes, labelled namespace, Secrets and CA ConfigMap must be in place before the install, because the chart does not provide them.